**Q: I'm new to the Claude Platform and keep seeing "prompt caching" mentioned. What is it, and when is it worth using?**

Prompt caching is a Claude Platform feature that lets developers cache frequently used context between API calls. For long prompts, it lowers both cost and latency.

It is effective in one pattern in particular: you want to send a large amount of prompt context once and then refer to that same information repeatedly in later requests. An application that sends the same long instructions or the same reference document with request after request matches that pattern, since the repeated material is the part worth caching. Anthropic describes the feature in its article "Prompt caching with Claude."